**The Mobile simulators toggle**

**Mobile simulators** is a toggle that an organization Owner can turn off. If an Owner has turned off simulators, the iOS Simulator pane in Claude Code Desktop (public beta, macOS) may not open when Claude runs your app. Restoring it takes two steps by two people: ask the Owner to turn **Mobile simulators** back on, and then quit and reopen Claude Desktop on your Mac.